**Steering adaptive thinking on Claude Sonnet 5**

Adaptive thinking, the default thinking mode of Claude Sonnet 5, has triggering behavior that prompts can steer. Large or complex system prompts can lead the model to emit thinking blocks more often than desired. Guidance such as the following addresses that:

```text
Thinking adds latency and should only be used when it will meaningfully improve answer quality, typically for problems that require multistep reasoning. When in doubt, respond directly.
```

The performance effect of any such prompt change should be measured.